**We route Claude Code through our own LLM gateway. Can Claude Code tell the gateway more about each request it sends?**

Yes, through opt-in request headers. Claude Code 2.1.273 (September 15, 2026) added five headers for LLM gateways:

- `x-claude-code-request-class`
- `x-claude-code-agent-type`
- `x-claude-code-prev-tool-durations`
- `x-claude-code-compaction`
- `x-claude-code-context-compacted`

They shipped as opt-in, so upgrading alone did not make them appear at the gateway. The switch was the `CLAUDE_CODE_GATEWAY_HINT_HEADERS` environment variable, set to `1`:

```bash
CLAUDE_CODE_GATEWAY_HINT_HEADERS=1 claude
```

If your gateway sees none of the five, run `claude --version` to confirm that the installed version is 2.1.273 or later, then check that the variable is set for the Claude Code process.